A project-management add-on keeps each team's connected-tool logins together. An admin removed one team holding four logins, and the add-on's alert channel lit up with five messages.

In Claude Managed Agents, a vault holds credentials, and its webhooks (beta) cascade. Deleting a vault emits `vault.deleted` plus a `vault_credential.deleted` for each credential inside, and both are final because nothing remains to fetch. Archiving behaves the same way, with `vault.archived` plus one `vault_credential.archived` per credential. For one alert per team, post on the vault-level event and handle the credential events quietly.

A different event deserves its own alert. `vault_credential.refresh_failed` reports that an `mcp_oauth` credential cannot be refreshed, either because the refresh token is invalid or because the OAuth server returned an irrecoverable error.